**I inherited admin duties for our Claude Enterprise account. How do I tell whether we're on one of the old plans?**

Open Organization settings > Organization and access and look at the seat names. If you see Chat and Chat + Claude Code seats, your organization has the legacy seat types of a usage-based plan, where usage is billed apart from the seat fee. Seeing "Standard" and "Premium" seats means the older seat-based plan, where a flat monthly fee per seat includes a usage allowance. Neither set is available for new contracts, which use the single Enterprise seat. Should it still be unclear, ask the person who set up the account or your Anthropic account manager.